**Avoiding double counts over a date range**

A user active on several days would be counted more than once if daily distinct counts were simply added. The Claude API's beta plugin analytics avoid that: wherever summing could double-count, a distinct count is instead recomputed exactly over the window, given as an approximation (typical error below 2%), or returned as null, according to the field. Creation-event counts, whose per-day values cannot overlap, are an exact per-day sum, and ordinary addable counters are summed. These rules define range-rollup mode on `GET /v1/organizations/analytics/plugins`, which `starting_date` activates.